The `artifacts` endpoints under `/v1/compliance/apps` in Anthropic's Compliance API address an artifact version through `{artifact_version_id}`. "Get artifact metadata" returns metadata for that version and leaves out the content body. "Download artifact content", at the `/content` sub-path, downloads the version's content for compliance purposes.

```http
GET /v1/compliance/apps/artifacts/{artifact_version_id}
GET /v1/compliance/apps/artifacts/{artifact_version_id}/content
```